**Q: Our team handles biologics that are already approved. Am I right that the Cortellis CMC Intelligence MCP covers that, and not just small molecules heading toward approval?**

Yes, that's correct. The Cortellis CMC Intelligence MCP, a connector that links Claude to Clarivate's global regulatory CMC content, spans two stages and two product types. On stage, the content addresses both pre-approval and post-approval requirements. On product type, it includes small molecule drug products as well as biologic drug products. Post-approval requirements for a biologic therefore fall inside the coverage described in its Claude marketplace listing, as do pre-approval requirements for a small molecule.